**A setup script that runs twice**

Rerunning a provisioning script against the same Claude Managed Agents (beta) vault, a store for credentials, produces a 409 when it tries to add credentials that are already active there. The collision is on the credential's key, which must be unique among active credentials in the vault. Look at `secret_name` if the credential is an environment variable, or at `mcp_server_url` if it is for an MCP server. The script should also respect the capacity limit of 20 credentials per vault.